Zoom's per-second and daily rate-limit errors both use code 429 and differ in their message, according to the rate-limits reference in the Zoom Plugin, a partner-built Claude plugin in Anthropic's knowledge-work-plugins repository. The first body below is returned for a per-second limit and the second for a daily limit, which points the caller to the response header.

```json
{
  "code": 429,
  "message": "You have reached the maximum per-second rate limit for this API. Try again later."
}
```

```json
{
  "code": 429,
  "message": "You have reached the maximum daily rate limit for this API. Refer to the response header for details on when you can make another request."
}
```